**Moving a prompt into a Claude batch: swap the params type**

A Rust developer who is putting prompts into Claude's Message Batches API may reach for `MessageCreateParams` to describe each one. That is the wrong type for this job in the Anthropic Rust SDK. The model name, the user message and the `max_tokens` value of a batched request go into a batch-specific type named `BatchCreateRequestParams`. With `prompt` holding the user's text, it looks like this:

```rust
let params = BatchCreateRequestParams::builder()
    .model("claude-opus-5-6")
    .messages([MessageParam::user(prompt)])
    .max_tokens(16000)
    .build();
```